`composer require "anthropic-ai/sdk" "guzzlehttp/guzzle:^7"` installs the Anthropic PHP SDK and Guzzle (constrained to `^7`) in a single command. The Rust setup pairs the SDK with a second package as well, using two commands: one for the `anthropic` crate and one for `tokio` with the `macros` and `rt-multi-thread` features.

```bash
cargo add anthropic
cargo add tokio --features macros,rt-multi-thread
```

Both SDKs are among those offered for working with Claude Managed Agents, a beta feature.